# Worked example: a fallback chain in Claude Code

A developer wants Claude Code to keep working when the primary model is overloaded or unavailable. The `fallbackModel` setting lists backup models to try in order. It is an array of model aliases or IDs, it may appear in any settings file, and it is unset by default. The entry `"default"` stands for the default model.

**The configuration**

```json
{
  "fallbackModel": ["claude-sonnet-5", "claude-haiku-5-5"]
}
```

**What happens in a session**

1. The developer sends a message while the primary model is overloaded.
2. Claude Code tries Sonnet 5. If Sonnet 5 isn't available either, it moves on to Haiku 5.5.
3. The backup that is available handles the remainder of the turn, and that turn runs with a cold prompt cache on the fallback model.
4. The developer's next message goes to the primary model first again.

**Variation: two files define the key**

Suppose the project file holds `["claude-sonnet-5"]` and the user file holds `["claude-haiku-4-5"]`. Most array settings merge across files, but `fallbackModel` doesn't. The file with the highest precedence provides the entire chain, so the result is `["claude-sonnet-5"]`, and the Haiku 4.5 entry is never used.

**Variation: a long list**

Claude Code keeps no more than three distinct allowed models from the array and ignores any beyond that.

**Variation: one session only**

Starting Claude Code with the `--fallback-model` flag overrides the setting for that session.